Two buttons sit in a library-catalog tool's admin screen: one sends the agent an ordinary request, the other orders a graded report. The developer expects to write two separate integrations.

One call covers both. In the Python SDK for Claude Managed Agents, `client.beta.sessions.events.send` delivers either kind of event to a session. Its `events` argument is a list of dicts, and the `type` key says which event each one is: `user.message` for a plain request, or `user.define_outcome` for a deliverable that is graded against a rubric and revised until it passes. Here `RUBRIC` is a string of criteria:

```python
chat = {"type": "user.message",
        "content": [{"type": "text", "text": "Review the auth module"}]}
graded = {"type": "user.define_outcome",
          "description": "Write a duplicate-records report as report.md",
          "rubric": {"type": "text", "content": RUBRIC}}

client.beta.sessions.events.send(
    session_id=session.id,
    events=[graded if wants_report else chat],
)
```

The conditional picks exactly one, because a kickoff uses one event or the other and never both.